A Slack administrator already linked the platform team's channel to GitHub so that Claude could chase code approvals. Now a release manager asks for a recurring weekday check on a repository's waiting pull request, and the administrator expects another round of setup.

None is needed. In Claude Tag, scheduled follow-ups on repositories use the same GitHub connection that code approvals need, with nothing extra to set up. That code connection is what lets Claude check pull request and review state.

The release manager can confirm that it is in place by posting `@Claude what can you access from this channel?`. Then she writes the follow-up as a message in the project channel, stating the schedule, when to nudge the reviewer, and what "done" includes.